Neighborhood, vibe and amenities are the three qualities a traveler can use to find a place to stay with one of the hotel plugins in the Claude marketplace. For every property, its listing says, the traveler can view photos alongside real-time rates and availability, which supports discovering, comparing and booking hotels at a destination. That description comes from the listing for DirectBooker.